**Design note: GitHub access that controls a Claude Approvals policy**

Claude Approvals reads its rules from a policy, a file such as `.claude/approvals.yml` in the repository, and reports on each GitHub pull request who has to approve it. Since the policy is a file, GitHub permissions determine who can alter it. Four kinds of GitHub access deserve an audit before you rely on the check.

**Merge access to the default branch.** Anyone who has it can change a policy file. Approvals treats a policy file as a protected file, which means that a pull request changing it can need a person with write access. The protection has two limits: the pull request's author can be that person, and a machine user, an account driven by a script or an agent, counts as a person.

**Control of the config repository.** An organization's rules come from a config repository. Anyone who can create a `claude-config` repository in the GitHub organization, or push to the config repository's default branch, can set those rules. The same people can bypass an individual repository's rules with `nested: bypass`.

**Repository admin rights.** The check blocks a merge only where GitHub requires it. A GitHub repository admin can stop requiring **Claude Approvals** in the repository's own branch rules without touching the policy file.

**Bypass rights.** A person who can bypass every rule that requires the check can merge past it.

An audit therefore needs these lists: who merges into the default branch, which of those accounts are machine users, who can create `claude-config` or push to the config repository's default branch, who administers the repository, and who can bypass all of the rules that require the check.